No JSON payload accompanies the example calls that archive a vault credential through the beta Claude API, even though the method is `POST`. The curl commands for `/v1/vaults/{vault_id}/credentials/{credential_id}/archive` consist of a URL, the method, headers and authentication. Two of the three Archive a Credential examples, the one for `api.anthropic.com` and the one for Google Cloud (Anthropic managed), mark the empty body with the header `Content-Length: 0`.